**Glossary for a first Claude Managed Agents project in Python**

**`anthropic` package.** The Python SDK that carries Managed Agents. It is installed with `pip install anthropic` and loaded with `import anthropic`.

**`beta` namespace.** The part of the client that holds the Managed Agents resources. Environments are reached through `client.beta.environments`, agents through `client.beta.agents` and sessions through `client.beta.sessions`.

**Environment.** The object that `client.beta.environments.create` returns when given a `name` and a `config` dict. Its `id` has the prefix `env_`, and a session receives that value as `environment_id`.

```python
import anthropic

client = anthropic.Anthropic()

environment = client.beta.environments.create(
    name="my-dev-env",
    config={
        "type": "cloud",
        "networking": {"type": "limited", "allow_package_managers": True, "allow_mcp_servers": True},
    },
)
```

**Agent.** A reusable, versioned object made by `client.beta.agents.create`. It has to exist before any session that uses it.

**Session.** The object made by `client.beta.sessions.create`. Because it must point at an existing agent, this call always comes after `agents.create()` and can never replace it.

**Agent toolset.** The built-in set of tools, attached as one entry in the agent's `tools` list. Three keys describe it: `type`, whose value is `"agent_toolset_20260401"`; `default_config`, an object of default settings; and `configs`, a list whose entries each address one tool by `name`.

```python
toolset = {
    "type": "agent_toolset_20260401",
    "default_config": {"enabled": True, "permission_policy": {"type": "auto"}},
    "configs": [
        {"name": "web_fetch", "enabled": False},
        {"name": "web_search", "enabled": False},
    ],
}
```

**`auto` permission policy.** The setting used in the toolset above. Under it, a tool call can pause until the application approves or denies it from its event-stream loop. An unattended run answers `deny`, and no run should answer `allow` to all paused calls.